**Query, entity and alert tools in the JupiterOne connector**

The JupiterOne connector for Claude includes three tools for looking at assets and alerts. `execute-j1ql-query` runs J1QL queries, the queries made against a user's JupiterOne asset inventory. `list-entity-types` is for exploring entity types. `get-active-alerts` retrieves active alerts. They are among the 24 tools named in the connector's Claude marketplace listing.